**Q: First time streaming from the Claude Messages API. I see three events with "content_block" in the name. What does each one contain?**

All three have a `type` and a numeric `index`; they differ in what else they carry.

- `content_block_start` adds a `content_block` field, holding a block object such as a TextBlock or ToolUseBlock.
- `content_block_delta` adds a `delta` field, holding a piece such as a `text_delta`.
- `content_block_stop` adds nothing, so `index` is its only field besides `type`.

Two illustrative events:

```json
{"type": "content_block_delta", "index": 0, "delta": {"type": "text_delta", "text": "Hello"}}
```

```json
{"type": "content_block_stop", "index": 0}
```

Because the stop event has no content of its own, collect what you need from the start and delta events.